Sandbox-per-session is a pattern for self-hosted sandboxes in Claude Managed Agents (beta). When an agent in this pattern has custom tools, which are tools your own code runs, you serve them by running the SDK worker inside the sandbox. The `ant` CLI worker isn't a substitute, as a custom tool implementation can't be registered with it.